**Create Session on Claude Platform on AWS: full curl request**

Create Session on Claude Platform on AWS starts a Claude Managed Agents session (beta) with one SigV4-signed POST. The request combines a regional host, three standard headers, AWS credentials, a workspace header and a JSON body naming the agent and environment.

```bash
curl https://aws-external-anthropic.$AWS_REGION.api.aws/v1/sessions \
    -H 'Content-Type: application/json' \
    -H 'anthropic-version: 2026-10-21' \
    -H 'anthropic-beta: managed-agents-2026-04-01' \
    --aws-sigv4 "aws:amz:$AWS_REGION:aws-external-anthropic" \
    --user "$AWS_ACCESS_KEY_ID:$AWS_SECRET_ACCESS_KEY" \
    -H "x-amz-security-token: $AWS_SESSION_TOKEN" \
    -H "anthropic-workspace-id: $ANTHROPIC_AWS_WORKSPACE_ID" \
    -d '{
          "agent": "agent_011CZkYpogX7uDKUyvBTophP",
          "environment_id": "env_011CZkZ9X2dpNyB7HsEFoRfW",
          "initial_events": [
            {"content": [{"text": "Where is my order #1234?", "type": "text"}], "type": "user.message"}
          ],
          "title": "Order #1234 inquiry"
        }'
```